**Q: As far as I know, plugins are beta only and need the `ce-plugins-2026-09-01` header. Do I still have to use the beta methods in the Anthropic C# SDK?**

That information is out of date. Version 13.21.0 of the Anthropic C# SDK (2026-12-14) added support for plugins and plugin marketplaces outside beta. The beta plugins methods also stopped sending the `ce-plugins-2026-09-01` beta header, because the API no longer needs it.

If you stay on the beta methods, expect changes from that release. The beta method and the CLI command that write a plugin's installation setting were renamed from set to update, which is the name they have outside beta. An installation setting's target also lost its `organization_member` variant, so remove any code that relies on it.